# Runbook: two places an advisor failure can surface

Services that use the Claude API advisor tool (beta, `advisor-tool-2026-03-01`) pair an executor, named in the request's top-level `model`, with an advisor, named in the tool definition's `model`. Failures appear either as a rejected request or inside the response content, and monitoring has to watch both.

## 1. The request returns `400 invalid_request_error`

Check the pair first. The advisor must be at least as capable as the executor, and only specific combinations are valid. The strictest case is a `claude-fable-5-2` or `claude-mythos-5-2` executor, which accepts `claude-mythos-5-2` or `claude-fable-5-2` and nothing else. A configuration that bumps the executor to 5.2 and leaves the advisor on `claude-fable-5-1` or `claude-mythos-5-1` gets a 400. These two executors also reject forced `tool_choice`.

If the pair is valid, check data retention. An advisor that requires it, such as Claude Opus 5.6, returns this 400 when the organization doesn't meet the requirement; `claude-opus-5-5` is the alternative.

## 2. The response contains a failed consultation

A failed consultation still produces an `advisor_tool_result` block, the same block type as a successful one, so counting blocks reveals nothing. Inspect the type of the block's `content`, which is `advisor_result` (plaintext advice), `advisor_redacted_result` (encrypted advice) or `advisor_tool_result_error`. In Python:

```python
for block in response.content:
    if block.type == "advisor_tool_result":
        if block.content.type == "advisor_tool_result_error":
            print("advisor failed:", block.content.error_code)
```

The `error_code` field holds one of seven values: `max_uses_exceeded`, `prompt_too_long`, `too_many_requests`, `overloaded`, `unavailable`, `execution_time_exceeded` or `model_not_found`. The first traces back to your own configuration: the tool's optional `max_uses` field caps consultations per request, and exceeding the cap produces `max_uses_exceeded`.